**When identical session-start text reaches Claude, and when it is dropped**

Unchanged text from a background session-start hook does not pile up in the conversation in Claude Code v2.1.295 and later. The script still executes on each event, but its `additionalContext` and `systemMessage` text is withheld if it equals what that hook last gave Claude, provided no synchronous `SessionStart` hook has contributed other text in the meantime. Delivery happens when the wording changes, and also on the first run following a compaction or a `/clear`. This rule governs async `SessionStart` hooks, which are command hooks set to `"async": true` on that event.